**My JSON Schema tool definitions keep drifting out of sync with the Python functions behind them. Can Anthropic's SDK build the schema for me?**

It can when you use the tool runner, the SDK helper that runs Claude's tool-use loop. The Python SDK's `@beta_tool` decorator turns an ordinary function into a runnable tool and derives the input schema from the function's signature, so the schema lives next to the implementation.

```python
import json

from anthropic import beta_tool


@beta_tool
def create_calendar_event(
    title: str,
    start: str,
    end: str,
    attendees: list[str] | None = None,
) -> str:
    """Create a calendar event.

    Args:
        title: Event title.
        start: Start time in ISO 8601 format.
        end: End time in ISO 8601 format.
        attendees: Email addresses to invite.
    """
    return json.dumps({"event_id": "evt_123", "status": "created", "title": title})
```

Pass the decorated function to `client.beta.messages.tool_runner()` as `tools=[create_calendar_event]`, with no hand-written `input_schema`.